**Our developers already have AWS CLI profiles. Can Claude Desktop on 3P just use those to reach Claude Platform on AWS?**

Yes. Claude Platform on AWS is the Claude API operated by Anthropic and billed through your AWS account, and Claude Desktop on 3P (19.9903.0 or later) can connect to it with a named AWS profile. Prepare the named profile on each device. Give the profile's role the same IAM permissions as the policy used for AWS sign-in, which allows `aws-external-anthropic:CreateInference` and `aws-external-anthropic:CountTokens` on the workspace, plus `sts:TagGetWebIdentityToken` and a conditioned `sts:GetWebIdentityToken`. Then open **Developer > Configure Third-Party Inference…** in the app. In the **Connection** section, set **Inference provider** to **Claude Platform on AWS** and **Credential kind** to **Cloud vendor profile**.